**Q: I've always picked a token budget for Claude's thinking and figured it was separate from `max_tokens`. Is a budget still the only way?**

Both assumptions need updating. The Claude API `thinking` parameter has an adaptive mode in which Claude decides when and how much to think:

```json
{"thinking": {"type": "adaptive"}}
```

Manual extended thinking uses `"enabled"`, and there you set `budget_tokens` to at least 1,024:

```json
{"thinking": {"type": "enabled", "budget_tokens": 1024}}
```

Thinking tokens count toward your `max_tokens` limit rather than sitting outside it. Which `type` values are accepted depends on the model, and so does the behavior when you omit `thinking`, so confirm both for the model you call.